**Three verdicts and one yardstick: single changes in a Claude API latency search**

After model, effort and thinking have been swept together, a measured latency search on a Claude API workload still has a list of other levers to assess. Each of them receives one measurement on the project's workload. The levers are taken in the order the workload's profile gives, and each is measured by the cheapest route that can see its effect.

The yardstick is always the baseline, meaning the current setup. A lever is never compared with the pile of changes kept so far, because the order of testing would then decide the verdicts.

Every measurement ends in a status and a one-line reason.

*Kept* means the change did its job on this workload. For most changes the job is a shorter wait on the chosen metric. A change that acts as a limit has a different job, so its evidence is different: whether quality held, how many tasks the limit ended, and what the worst case became.

*Dropped* needs clear evidence. The change fell short of the quality bar by more than the noise, or it broke the limit on the second wait (another waiting time tracked beside the chosen metric) by more than the noise, or it made its own target measurably worse.

*Can't tell* covers the ground between those two. It applies when the seconds lie within the noise, or when quality lies within the noise of the bar. The status does not remove a change from the search. If the point estimate, the single measured value, is favorable, the change stays in play and can be tried later in a combination with other changes.